**Where to perform a login exchange**

A parking-garage occupancy agent needs a gate vendor's API, which issues session tokens through an OAuth client-credentials grant. The draft design stores the client secret out of the agent's sight and lets a script in the sandbox do the login.

That hides only half of the exchange. In Claude Managed Agents (beta), an `environment_variable` credential in a vault appears in the sandbox as an opaque placeholder, swapped for the real secret on the way out. Substitution is outbound only. The vendor's reply, including the session token, reaches the sandbox unredacted.

For exchange-based flows, move the login out of the sandbox. The company's backend runs the grant itself and stores the resulting token in the vault instead of the client secret. The agent then works with a placeholder for that token. This credential type is not yet supported with self-hosted sandboxes.